**Telling the Claude API which batch to delete**

A deletion request in the Claude API's Message Batches API identifies its target in the URL path. You place the batch's ID, a string such as `msgbatch_013Zva2CMHLNnXjNJJKqJ2EF`, after `/v1/messages/batches/` and send the request with the `DELETE` method. Only batches that are done processing can be removed this way, so cancel a running one beforehand. In the beta API reference for Delete a Message Batch, this string is the endpoint's only path parameter, and its name is `message_batch_id`.